Scrolling through a long list of CloudFormation stacks, an engineer at a regional bakery chain is looking for the one that lets Anthropic write to the Amazon S3 bucket of a retired shift-planning assistant.

With customer-owned storage for Enterprise Frontier Safeguards (EFS, a Claude Platform beta), the stack's name appears in the original deploy command. It is `anthropic-storage-<RoleDigest>`, or `anthropic-storage-<organization ID>` when the setup uses fixed role names. Deleting that stack removes Anthropic's access while keeping both the bucket and its key. It is the final step, after the delete of the bucket's External Storage (Anthropic's record of the bucket) has finished.

Reversing it takes more than a redeploy. Deploying the template again doesn't restore Anthropic's access, so the engineer contacts the Anthropic account team before selecting that bucket for a workspace again.